**Decision guide: choosing a web search option for Claude Desktop on third-party (3P)**

Administrators have four ways to give Claude web search. Start from what the organization already runs.

**The provider offers search and its backend is acceptable.** Use provider-native search. It is available on the Anthropic API, Claude Platform on AWS, Claude Models on Google Cloud (Anthropic managed), Google Cloud's Agent Platform and both hosting options of Microsoft Foundry. The provider executes each search server-side, so any setup happens with the provider and Claude Desktop needs no setting.

**The provider is Amazon Bedrock or a custom gateway, or you want to pick the backend.** Use built-in search, configured in `managedMcpServers` and backed by Brave, Tavily, Exa or your own server. After it is configured, the app no longer offers provider-side search and sends the model's search calls to the built-in server. Choose it as well when the Claude apps gateway uses Amazon Bedrock upstream for any model, since Claude Desktop can't see which upstream the gateway routes to.

**A custom gateway is already running.** Gateway-side search fits. It lives in the gateway's configuration, and the backend is whatever the gateway is wired to. A gateway provides Web Search only when it runs the search itself, implements Anthropic's `web_search` server tool, or passes that tool through to a provider that implements it.

**A search MCP server is already running, or you use Amazon Bedrock AgentCore.** Add it as a remote search MCP in `managedMcpServers`. The backend is whatever that MCP server exposes.

**No web search is wanted.** Add `"WebSearch"` to `disabledBuiltinTools`. For a Claude apps gateway with a Bedrock upstream, the entry goes in the gateway's Claude Desktop overlay. It also blocks the built-in web search tool, so never combine it with built-in search.